Everything looked right at a parcel-locker company: the new role had read access to the security review, and it was assigned to the backend group. Yet a senior developer in that group, listed as an **Admin**, saw nothing.

The cause is her role type. A custom role gives access to the claude.ai Security posture page only to a member whose role type on the Members page is **Custom**. For a member of another role type, such as **User** or **Admin**, custom roles give no access to the page, even if the role has **Can view** or **Can manage** in its **Security posture** row.

To diagnose this, open the Members page and check her role type rather than editing the role again. The custom role can open the page for her only if that role type is **Custom**.